At a recently acquired staffing company, the controller keeps hearing executives disagree about who answers for which number and how often it gets reported. The KPI (key performance indicator) dashboard template in the value-creation-plan skill, from the private-equity plugin of Anthropic's anthropics/financial-services repository, assigns both. Each KPI has a current value, a Year 1 target, an owner and a reporting frequency.

| KPI | Owner | Reporting Frequency |
|---|---|---|
| Revenue | CEO | Monthly |
| EBITDA | CFO | Monthly |
| EBITDA margin | CFO | Monthly |
| New customer wins | CRO | Weekly |
| Net retention | CRO | Monthly |
| Employee turnover | CHRO | Monthly |
| Cash conversion | CFO | Monthly |

The CFO owns three metrics, the CRO two, and the CEO and CHRO one each. New customer wins is the only weekly metric. The current and target columns are blank in the template and are filled in for the company.